When Dmitri, an engineering lecturer, asks an AI for forty slides at once, he gets walls of text that duplicate what he planned to say aloud.

The Lecture Slide Deck option in Lesson 4 of Claude Academy's AI Fluency for Educators course breaks the job into steps. Dmitri first shares his course context and topic, explains his presentation style and classroom dynamics, discusses what the slides should accomplish versus what he will provide verbally, and indicates visual preferences or institutional templates. He then asks for an initial outline and evaluates its flow and complexity. Next he picks one crucial slide to develop in detail with the AI, explains why certain approaches suit his students, and combines the results to build the full deck. His final check verifies factual accuracy, notes where images or citations are needed, and documents how AI contributed.